If a self-hosted Claude Managed Agents server won't start after a rollback to version 0.17 or anything older, a leftover grants setting is one possible cause. Workload authorization grants, the beta feature that gets per-agent OAuth access tokens for protected MCP servers, are absent from those versions. The setting that blocks startup there is `agent_identity.wag`, so it must not be set on such a release.